**Q: Checking my understanding of `browser_toolset_20260801`: I add a single entry to `tools`, but Claude still calls each browser action as a separate tool. Correct?**

Yes. With Claude's browser toolset, `browser_toolset_20260801`, you declare one toolset entry in `tools`. The model then calls each browser action as its own tool: `navigate`, `read_page`, `left_click` and the rest. A driver is the piece that takes those calls and runs them in a browser. The Browser Toolset Quickstart in the anthropics/claude-quickstarts GitHub repository includes a small example driver, in Python and TypeScript, that plays this role for one Chromium tab over the Chrome DevTools Protocol.